In both Go and Java, the request to cache a tool's output is made from inside the tool function rather than from the code that drives the runner. With the Claude SDK tool runner (beta), a Go handler fills the `CacheControl` field of an `anthropic.BetaTextBlockParam` with `anthropic.NewBetaCacheControlEphemeralParam()`. A Java lambda calls `.cacheControl(BetaCacheControlEphemeral.builder().build())` on a `BetaTextBlockParam` builder. The two languages need this approach for the same reason: their runners currently give no way to put `cache_control` on the enclosing `tool_result` block, which leaves the inner text block as the place for the prompt caching marker.